# Questions about what carries over between the Claude Code CLI and the Claude Agent SDK

**Can one set of hooks serve both developers in the CLI and an SDK application?**

Yes, with filesystem hooks. These are defined in `settings.json` and are the same hooks configured for interactive Claude Code sessions, so they are the type best suited to sharing between CLI and SDK sessions. The SDK loads them when `settingSources` (`setting_sources` in Python) includes the relevant source. For example, `"project"` loads hooks from `.claude/settings.json`.

**Is there an SDK option that turns on agent teams?**

No SDK option configures them directly. Agent teams belong to the Claude Code CLI. In a team, multiple Claude Code instances coordinate through shared task lists and direct inter-agent messaging. One session acts as the team lead and coordinates work across teammates that operate independently.

**Do the Python and TypeScript SDKs offer identical hook events?**

They do not. A hook event is the execution point at which a hook fires, such as `PreToolUse` before a tool call. TypeScript supports additional events that go beyond Python's, including `SessionStart`, `SessionEnd`, `TeammateIdle`, and `TaskCompleted`. A project that needs callbacks on those events should weigh this when picking a language.

**Will an SDK agent follow the project conventions already written for Claude Code?**

It will if they are in CLAUDE.md and the project source is loaded. Setting `settingSources: ["project"]` loads CLAUDE.md automatically. Omitting `settingSources` makes `query()` read the same filesystem settings as the CLI, while `settingSources: []` disables user, project, and local settings.